**Why hold off on a multi-model setup if it promises savings?**

*I've shipped plenty of LLM systems, and splitting work across Claude models looks like the obvious first move to me.*

It sits in the group that gets applied last. On the Claude API, the tradeoff levers are budgets, effort, model choice and multi-model architectures, and all four exchange cost for intelligence. Each one changes what the model can do, so overshooting costs you output quality. The free wins (prompt caching, input-token hygiene, loop hygiene, output-token hygiene and batch processing) never touch that quality, which is why they are exhausted first. When you do reach a tradeoff, have an eval covering that traffic before applying it. Without one, a saving can't be told apart from a regression.